A QA engineer named Tomasz tests several MCP servers in the MCP Inspector. One of them has moved to the 2026-07-28 revision of the Model Context Protocol and the others have not. He wants to tell the Inspector, server by server, which version of the protocol to speak, and he is looking for the place to do it.

The setting is the protocol era, stored for each server as `protocolEra`. It takes one of three values: `legacy` (before the 2026-07-28 revision), `auto` (probe first, then fall back) or `modern` (exactly that revision).

In the Inspector's web client, Tomasz opens **Server Settings** and uses the Protocol Era selector, which lists all three choices. If he defines his servers in a catalog or config file, he sets the `protocolEra` field for the server in that file:

```json
"protocolEra": "modern"
```